A junior developer at a museum has been asked to extend a TypeScript server that connects the collections database to outside software. He knows the language but has never seen how this kind of server is organized, and he wants one document that goes from folder layout to finished code.

The Node/TypeScript MCP Server Implementation Guide, part of the mcp-builder skill in Anthropic's `anthropics/skills` repository, is written for this. It gives Node/TypeScript best practices and examples for implementing MCP servers with the MCP TypeScript SDK. Its topics are project structure, server setup, tool registration patterns, input validation with Zod (the schema library the SDK uses to check inputs at runtime), error handling and complete working examples. The guide covers v1 of `@modelcontextprotocol/sdk`, so it fits the museum's server only if that server already depends on v1; new servers should use the v2 guide.